Keeping an agent on Claude Haiku 4.5 or a Claude 4.6 or later model working past a nearly full context window takes a few explicit statements. Tell Claude that its window "will be automatically compacted as it approaches its limit," so work can resume indefinitely from the same point. Have it write progress and state to memory ahead of the refresh. Ask for as much persistence and autonomy as possible, and rule out artificially ending any task early, whatever context remains. These points make up Anthropic's sample prompt for agent harnesses that compact context or save it to files, such as Claude Code.